# Decision guide: which switch removes an input that `settingSources` ignores?

In the Claude Agent SDK, `settingSources` (Python: `setting_sources`) governs user, project, and local settings. Several other inputs are read whatever its value, and each has a separate control. Identify where the input comes from, then apply the matching action.

**Does it come from an MDM plist, a registry policy, or a managed settings file?** This is endpoint-managed policy, which loads from the host. Disabling it means removing that plist, registry policy, or file from the host.

**Does it come from your Claude organization?** Server-managed settings are fetched on an eligible configuration when the session's credential qualifies. An organization OAuth login, a directly configured API key, and a `user_oauth` Anthropic profile are examples. No SDK option turns them off, so take the request to an Owner in the organization.

**Does it come from `~/.claude.json`?** This global config is read with any `settingSources` value. Relocate it with `CLAUDE_CONFIG_DIR` in `env`. Its MCP servers do depend on the list: user-scope servers need `"user"`, and local-scope servers need `"local"`.

**Is it a claude.ai MCP connector?** Connectors arrive with a claude.ai login. They stay out when `CLAUDE_CODE_OAUTH_TOKEN` carries a `claude setup-token` token. Any one of these disables them:

- `strictMcpConfig: true`
- `disableClaudeAiConnectors: true` in settings
- `ENABLE_CLAUDEAI_MCP_SERVERS=false` in `env`

An empty `mcpServers: {}` does not.

**Is a sandboxed command restricted from a credential?** While the command sandbox runs, Claude Code applies the `sandbox.credentials` `deny` entries and retains the `credentials.files` `mask` entries from `~/.claude/settings.json`, even if user settings are excluded. They serve only to narrow what sandboxed commands can access. Delete the entries from that file to lift them.